`@latest` does not cross a major version when the `ant` CLI is installed with Go. Running `go install 'github.com/anthropics/anthropic-cli/cmd/ant@latest'` keeps fetching the newest v1 release, and nothing in the output flags it. Getting the 2.0.0 CLI, which uses Claude API version `2026-10-21`, takes a different path:

```bash
go install 'github.com/anthropics/anthropic-cli/v2/cmd/ant@latest'
```

Go's rule is that modules at major version 2 and above carry the version at the end of their path, which makes the CLI's module path `github.com/anthropics/anthropic-cli/v2`.